**Is there a switch to turn on messaging between Claude Code sessions?**

No setting has to be enabled for Claude to message your other Claude Code sessions. What matters is whether the session qualifies: it must satisfy the provider requirements and run a recent enough version. Native Windows needs Claude Code v2.1.234 or newer, while macOS and Linux need v2.1.224 or newer. Linux inside WSL 2 falls under the Linux minimum, v2.1.224. Once those conditions hold, cross-session messaging is active.